A trainer preparing new review staff wants to show them how the generated report is laid out so they can find what they need. The audit justification document from the Prior Authorization Review skill (anthropics/healthcare repository) begins with a required disclaimer header and continues with eight sections:

1. Executive Summary
2. Medical Necessity Assessment
3. Criterion-by-Criterion Evaluation
4. Validation Checks
5. Decision Rationale
6. Documentation Gaps (if any)
7. Audit Trail
8. Regulatory Compliance

The Executive Summary holds the request ID, member and provider details, the decision and overall confidence. Decision Rationale gives the count of criteria met, such as "5/5", along with key supporting facts. Documentation Gaps lists each gap with its criticality level and its impact on the assessment. Claude writes the whole report to `outputs/audit_justification.md`.